In the Zoom plugin's Meeting SDK Web Client View runbook, the third branch of the fast decision tree deals with "Random event behavior". The runbook traces it to event listeners and names two faults: listeners that were attached multiple times, and listeners that were detached too early. The Zoom plugin is found under `partner-built/zoom-plugin` in Anthropic's knowledge-work-plugins GitHub repository.